Claude Cowork shows its value for business leaders in four places, according to Anthropic's deployment guide: speed, quality, scale, and capacity for work that was not being done. On speed, the guide claims that call prep which took thirty minutes of digging through CRM notes, email threads and call recordings takes two. It also claims that a first-pass contract review that blocked a deal for a week happens the same afternoon.